**Q: I've been selling for years but just started with the Common Room plugin. How does it define End User and Gatekeeper?**

Both are among the five personas in the Spark persona classification, the list of contact roles in the Common Room plugin's Contact Signals Interpretation Guide. An End User is a primary product user, and this person influences renewal through NPS (Net Promoter Score) and feedback. A Gatekeeper controls access, and the guide warns that this persona "must be navigated carefully." The End User's weight comes from product use and what they report about it, while the Gatekeeper's comes from control over access. The other three personas are Champion, Economic Buyer and Technical Evaluator.